**Revocation call failed with `invalid_client`, but Client authentication history in the Claude Console shows nothing for it. Is the log broken?**

The log is working as designed: Client authentication history doesn't record the Claude Platform OAuth revocation endpoint. There, `invalid_client` means `auth.claude.com` couldn't authenticate your app, and you need to check the claims yourself in your client assertion, the short-lived JWT your identity provider signs. For example, `aud` must be your app's configured audience, not your client ID.

The history helps with the pushed authorization request (PAR) and token endpoints. From those, `invalid_client` means the client ID is unknown or the client assertion failed a claims check, and the history says which check failed. Claude Platform OAuth is in beta, so this can change.